**Q: I'm sizing how many documents my Claude API agent can read in one go. Do I need to leave room for its reasoning, or does that live somewhere separate?**

Leave room for it. Claude's thinking counts against the context window, so it shares that space with your documents and tool results. An agent feels this most during a tool loop, which is one assistant turn made of several requests. On every Claude model, the thinking from earlier requests of the current turn stays in the context, where it is also billed as input. The amount varies: the first request after user input typically holds most of the reasoning, and a request that only processes tool results can skip thinking at any effort level.